Until now, a hiking app's trail chatbot has sent each user message as one line of text. A new feature lets hikers attach a trail-map picture with a question, and the developer cannot see how a single string would hold both.

On the Claude API, the `content` of a `role: "user"` message can be an array of content blocks rather than a string. For vision, that array holds an image block followed by a text block carrying the question. The call is the same `client.messages.create` the TypeScript SDK chatbot already uses:

```typescript
const response = await client.messages.create({
  model: "claude-opus-5-6",
  max_tokens: 16000,
  messages: [
    {
      role: "user",
      content: [
        {
          type: "image",
          source: { type: "url", url: "https://example.com/image.png" },
        },
        { type: "text", text: "Describe this image" },
      ],
    },
  ],
});
```

A `"base64"` image source fits the same array position.